**Reading Claude Platform rate limits without a hand-kept spreadsheet**

*We track our Claude rate limits in a spreadsheet that someone updates by hand. Can code read them instead?*

Yes. Claude Platform has a Rate Limits API, documented with the Admin API for organization management. Its report endpoints return rate limits at two levels: the organization, and the workspaces that belong to it. The endpoints support filters, so a script can request a narrower report. Both the endpoints and their filters are described at `https://platform.claude.com/docs/en/manage-claude/rate-limits-api.md`. Take the exact paths and filter names from that page before you write the job that replaces your spreadsheet.